Anthropic Sandbox Runtime (srt) filters network traffic through a proxy, and that proxy includes a re-signer for AWS Signature Version 4 (SigV4). To hold the re-signer to known behaviour, the anthropics/sandbox-runtime repository relies on vectors from the official AWS suite, `aws-sig-v4-test-suite`, part of which it vendors from boto/botocore into its own fixtures. The test file that consumes these vendored vectors and pins the proxy's SigV4 re-signer is `test/sandbox/aws-sigv4.test.ts`.